A podcast platform lets hosts upload transcripts for Claude to turn into show notes. To warn users about expensive jobs, the developer guesses size by dividing the character count by a fixed number, and the guesses keep drifting from the bill.

Token counting on the Claude API replaces that guess. Tokens are the units in which input is priced, and the TypeScript SDK method `client.messages.countTokens(...)` counts a request's input tokens before the request is sent. The developer passes the model, messages and system prompt planned for the real call:

```typescript
const countResponse = await client.messages.countTokens({
  model: "claude-opus-5-6",
  messages: messages,
  system: system,
});
console.log(countResponse.input_tokens);
```

Multiplying `input_tokens` by the model's per-token input price gives an estimated input cost, which the app can display before the host confirms. The estimate concerns input only.